`message_delta` is the Claude API stream event for message-level updates, as opposed to updates to one content block. It contains the `stop_reason`, which says why the response ended, along with usage information. That makes it the event to look at for tracking token usage in a stream. With the Python SDK's `client.messages.stream()` helper, usage is also assembled into the message returned by `get_final_message()`.